**Q: How do I pick which Claude model my plugin's agent runs on in Claude Code, and which should I choose?**

The choice goes in the required `model` field of the agent's YAML frontmatter. The agent-development skill (version 0.1.0) in Anthropic's plugin-dev toolkit lists four values. `inherit` uses the same model as the parent. `sonnet` selects Claude Sonnet, which the skill labels balanced. `opus` selects Claude Opus, labeled most capable and expensive. `haiku` selects Claude Haiku, labeled fast and cheap.

The skill recommends `inherit` unless the agent needs specific model capabilities, and its file template uses that value:

```yaml
model: inherit
```